**Apollo Skills also deals with general GraphQL work like designing a schema, not just individual Apollo products. Correct?**

Correct, going by the plugin's listing in the Claude marketplace. Apollo Skills is a set of Apollo GraphQL agent skills for Claude Code, and its description has two parts. The first names specific tools, such as Apollo Client, Apollo Server and the Rover CLI. The second states that the plugin "Covers schema design, query optimization, and GraphQL best practices." Those are the three topics that the listing claims beyond the product names. A developer who is using Claude Code to design a GraphQL schema or to optimize a query is working within the stated scope of Apollo Skills.